**How long does Claude Desktop wait before the forced restart onto a version we installed, and can I shorten it?**

The wait is set by `installedUpdateEnforcementHours`. It applies in third-party (3P) deployments with `disableAutoUpdates` set, once you've turned on the automatic restart by setting `installedUpdateEnforcementEnabled` to `true`. The clock measures the time after the app finds the newer version on the device.

With a number from 1 to 72, Claude Desktop restarts when those hours end, even while someone is using the computer. With the key unset, the app waits 72 hours and then until the computer has been idle for 10 minutes. Either way, the hours count only while the app is open and the computer is awake, and the restart normally waits while Claude is working on a task.